**Tool execution in the Ruby MCP client's tool loop**

The tool loop of the Ruby client in the Model Context Protocol (MCP) tutorial "Build an MCP client" runs every tool call that Claude requests, executing each one through the MCP server. It then sends Claude the assistant turn and all of the tool results, attaching the tools again. The `chat` helper takes care of that last part, because it passes `tools` on each API call:

```ruby
def chat(messages, tools)
  anthropic_client.messages.create(
    model: ANTHROPIC_MODEL,
    max_tokens: MAX_TOKENS,
    messages: messages,
    tools: tools
  )
end
```